The `APIKey` object in the example response of Retrieve API Key (`GET /v1/organizations/api_keys/{api_key_id}`, part of Anthropic's Admin API and callable with an Admin API key) carries `"type": "api_key"` and an `id` that begins with `apikey_`. The sample key is named "Developer Key", has the key type `user` and is active. An excerpt of those fields:

```json
{
  "id": "apikey_01BcDeFgHjKmNpQrStUvWxYz",
  "key_type": "user",
  "name": "Developer Key",
  "status": "active",
  "type": "api_key"
}
```